**`insert` and its three inputs: `path`, `insert_line`, `insert_text`**

In Claude's text editor tool (`str_replace_based_edit_tool`, used through the Claude Messages API), `insert` adds text at a specific location in a file. `path` names the file to modify, `insert_text` carries the addition, and `insert_line` gives the line that the addition follows. A value of 15 therefore places the text below line 15, not above it, and 0 stands for the beginning of the file.

```json
{
  "command": "insert",
  "path": "primes.py",
  "insert_line": 15,
  "insert_text": "# List helpers\n"
}
```